**Troubleshooting: spend is missing under a project tag value**

*Symptom.* Your Claude Enterprise organization tagged a claude.ai project, for example with the tag key `cost_code` and the value `CC-4410`, but the total for that value looks too low. The totals are on the spend by project or tag page (claude.ai/admin-settings/usage/projects) under **Organization settings**, grouped by your tag key. The Admin API for project tags is in beta for eligible organizations.

Check these causes in order.

1. **The change is recent.** Reports can lag a tag change by some hours. Look again later.
2. **The work came before the tag.** A tag starts counting when it is set and does not reach back to earlier usage. The same holds for a gap: if the tag was removed for a while, usage from that period stays untagged after the tag returns. Tagging a project ahead of its first use avoids the problem.
3. **The usage happened somewhere the project's tags don't apply.** They cover only usage inside that project, and only in some Claude products. Some usage belongs to no project at all.
4. **The project was upgraded.** When a classic project (one that bundles chats) moves to the new projects experience, new work runs in the upgraded project. That project is identified by its own ID, so check the tags under that ID.

*A related mismatch.* If a report built by your own systems shows less than the spend page, remember that the page's totals also include tags on chats and sessions. Your own reports need to include those tags to cover the same ground.